Policy language generated "out of thin air" is what Anthropic's ai-governance-legal plugin tells Claude to avoid when drafting an AI usage policy. The wording should come instead from published models: the ABA AI Toolkit, guidance from state bars, ILTA's model policy, templates from CLOC, and publicly available policies of peer firms or companies. Each document's content gets cited and then adapted. This discipline is written into the policy-starter skill in the claude-for-legal repository.